As many as 130 restarts a day hit one production line in the winter of 2023 to 2024, according to CEO David Humphreys, who told Anthropic it was the most persistent problem that plant had faced. A stop and restart is required whenever a filament breaks. The line forms thousands of these fine filaments from melted polyester pellets and lays them into a sheet, the mat used to reinforce high-end shingles. The facility is the Columbus, Kansas, plant of TAMKO Building Products.